**Showing agent team teammates in split panes in Claude Code**

Teammates in a Claude Code agent team share your main terminal pane by default, a mode called `"in-process"`. For iTerm2's native split panes via the `it2` CLI, pick `"iterm2"`. On macOS, Linux, or WSL, `"tmux"` gives split panes with tmux or iTerm2, whichever your terminal is detected as. Choose `"auto"` to split when running inside tmux, or inside iTerm2 with either `it2` on your `PATH` or tmux installed, falling back to the main pane elsewhere. All four are values of the `teammateMode` setting.